**`prompt.md` and `case.yaml` in the same eval case**

`prompt.md` frontmatter overrides the matching `case.yaml` fields when a Claude Code plugin eval case (v2.1.269 or later) contains both files. The exception is `disallowed_tools`, where the two lists combine. The body of `prompt.md` is the prompt, and `graders/*.md` files are added after any graders listed in `case.yaml`. With the files below, the turn cap is 30, and both `Agent` and `TaskStop` are removed.

```yaml
# case.yaml
schema_version: "1.1"
name: summarize-diff
execution:
  max_turns: 20
  disallowed_tools: [Agent]
```

```yaml
---
max_turns: 30
disallowed_tools: [TaskStop]
---
```